Coming from another agent framework, Dae-won expects to install a package, create an agent object inside his company's web server, and call it from a request handler. His deployment estimate for the new Python project says half a day.

The Claude Agent SDK works differently. With in-process SDKs such as the OpenAI Agents SDK and Google ADK, an agent is an object instantiated inside the web server. A Claude Agent SDK agent is a process, meaning a running Python interpreter with the SDK loaded. The Claude Cookbook guide "Hosting your agent" (May 22, 2026) draws two consequences. Isolation becomes trivial, because one container is one blast radius. Hosting becomes a distributed-systems problem rather than a pip install problem. Dae-won's plan has to cover spawning containers, routing requests to the container that owns each conversation, container lifecycle, and persisting transcripts, or hand them to a host.